Raising or lowering the confidence score that a review issue needs in order to be reported takes an edit to one line of text:

```markdown
Filter out any issues with a score less than 80.
```

The number `80` is the default, and it can be replaced with any preferred threshold in the range 0-100. The line sits in `commands/code-review.md`, the command file behind `/code-review` in Anthropic's Code Review Plugin for pull requests.